**How many years as a Core Maintainer before you can get promoted to Lead Maintainer of MCP?**

There is no such promotion. Lead Maintainer is the founding role of the Model Context Protocol (MCP) project, it is held for life, and no advancement path leads into it. It belongs to the founders and their successors only, with a successor appointed when a Lead Maintainer leaves the role.

A Lead Maintainer carries every duty and privilege of a Core Maintainer, such as voting on Specification Enhancement Proposals (SEPs) and governance matters. On top of that come extra powers: the veto, the ability to appoint and remove Core Maintainers, and the ability to act alone.